**Seeing which telemetry destinations an organization has**

An administrator who wants an inventory of an organization's telemetry destinations, or only of those that cover particular workspaces, can get it from one read request to the Claude API. Results arrive in newest-first order, so recent additions sit at the top. The request uses the GET method on the path `/v1/organizations/telemetry_destinations`, and the operation is named List Telemetry Destinations.